Several messages can separate a slow custom tool call from its outcome on the Messages API. A `run_tests` call is issued as `toolu_01`, gets an immediate answer marked `status: "running"`, and is followed by a `wait` call. Only the closing `user` message delivers the test summary, and it points back by naming the original ID again:

```json
{ "type": "tool_result", "tool_use_id": "toolu_01", "content": "227 passed, 1 failed: test_login" }
```

The repeated `tool_use_id` is the link. Async tools, on Claude Opus 4.8 and newer models, call a result sent after the first one a late result.